**No access to the portal**

Aiko is a contractor who wrote most of a warehouse-scheduling plugin for a client. She wants to see the full list of problems that would keep it from being listed, but she isn't one of the people able to submit plugins.

That list comes from the **Validate** button in the Claude plugin directory's developer portal at claude.ai/directory/manage, and the portal is open only to people who can submit. Aiko has to ask someone who can submit to run **Validate** for her.

In the meantime, if she has Claude Code, Anthropic's command-line coding tool, she can catch syntax and schema errors herself:

```bash
claude plugin validate ./your-plugin
```

That command only confirms that the files are well-formed. The directory's requirements are checked by the portal's **Validate**, so she still needs that person's help.